# Reading one day of skill usage in the Claude API

The Claude API reports how an organization uses its skills through the Get Skill Usage endpoint, `GET /v1/organizations/analytics/skills`. The response lists usage metrics per skill and is sorted by skill name by default. Access has two conditions: the organization must be on a Claude Enterprise plan, and the API key must carry the `read:analytics` scope.

The simplest request asks about a single day. The optional `date` query parameter takes a UTC date in YYYY-MM-DD format, and the earliest accepted value is 2026-01-01.

```http
GET /v1/organizations/analytics/skills?date=2026-03-10&limit=250
```

`date` has an alternative, `starting_date`, which opens a date range. A request uses one or the other and never both.

Freshness limits which day can be requested. Data typically becomes available with a 1-day lag, although the lag varies by query. When the requested date is too recent, the endpoint returns an error that names the latest available day, so a client can read from the error which day to ask for. Numbers for an available day are also not final at once, because they may be revised by a few percent over the following days.

Results arrive in pages. `limit` sets the page size to any number from 1 to 1000, and the default is 100. The example above asks for 250 results per page. Pagination is cursor-based: to continue, the client takes the `next_page` field from a response and sends it as the `page` query parameter. That cursor is opaque, meaning that it is a value to pass back unchanged. It is not a page number to calculate.